On December 14, 2026, a change to the Claude sidebar was announced for people on Free, Pro, Max, and Ultra plans who use Claude on the web or through Claude Desktop. The row that had been labeled Artifacts was replaced for them by one that holds chats as well as artifacts. According to the Claude changelog entry of that date, the new row is called Your library.